**Q: I'm brand new to Claude. What's the overall process for bringing over what my old chatbot remembers about me?**

Claude has a built-in import flow with three steps:

1. Export your memory from your current AI service by giving it a prompt that asks it to list everything it has stored about you. Anthropic provides a recommended prompt for this.
2. Open the import flow in Claude by selecting "Start import" in your settings.
3. Paste the exported text into the text box and click "Add to memory."

Memory imports work on Free, Pro, Max, Ultra, Team, and Enterprise plans, on the web and in Claude Desktop. They're experimental and still in active development, so Claude may not always successfully incorporate the imported memories.